Configuring a Kubernetes deployment of Claude Platform MCP tunnels, currently in research preview, involves editing a local `values.yaml` to set the tunnel attachment and routes. To get a starting file holding the chart's defaults, point Helm at the `mcp-tunnel` chart's OCI address, pin version 2.1.0, and redirect the output of `helm show values`:

```bash
helm show values \
  oci://us-docker.pkg.dev/anthropic-public-registry/charts/mcp-tunnel \
  --version 2.1.0 > values.yaml
```